If `web_fetch` returns no page and `web_search` returns no result in a Claude Managed Agents session (beta API in the TypeScript SDK), check the environment's networking mode. Under `limited` networking these tools are confined to named hosts, so an environment that names none gives them nothing. The fix is to add the sites that the job reads to `allowed_hosts`, keeping in mind that the sandbox can then reach those hosts too.